`Failed to load marketplace configuration` is the Claude Code error for a marketplace registry file, `~/.claude/plugins/known_marketplaces.json`, that exists but either isn't valid JSON or can't be read. An empty file triggers it as well, and `claude plugin install` then prints:

```text
✘ Failed to install plugin "my-plugin": Failed to load marketplace configuration: JSON Parse error: Unexpected EOF
```

Its companion message, `Marketplace configuration file is corrupted`, covers a different case: the JSON parses, but the contents don't match the registry schema.